State tort claims that accompany a trade secret dispute may not survive, because a state's UTSA trade secret law might preempt them. Unfair competition, conversion and breach of confidence are the examples. The outcome varies by place, with contract claims preserved in some jurisdictions and most tort claims over the same facts preempted in others. For that reason the infringement-triage skill of the ip-legal plugin, which Anthropic publishes in claude-for-legal, directs Claude to raise a preemption flag wherever the issue might arise.